**Interpreting a null previous value for Smart Reports**

Smart Reports describe how an organization uses Claude. If the organization had never set the option that turns them on, the plan default was in effect, and the Compliance API shows that earlier state as null rather than `false`:

```json
{
  "type": "smart_reports_enabled",
  "current_value": true,
  "previous_value": null
}
```

Otherwise the values are booleans. `GET /v1/compliance/activities` lists this change inside a `ClaudeOrganizationSettingsUpdated` activity under the type `smart_reports_enabled`.